**HIPAA applicability is not something Anthropic decides for Claude customers**

Whether HIPAA applies to an organization that uses Claude turns on two things: the services it provides and who it provides them for. Anthropic can't make that determination on the organization's behalf. A nonprofit on Claude Team or Enterprise that is unsure should ask its legal counsel or compliance lead, and should do so before any client health details go into Claude. If HIPAA does apply, protected health information needs a Business Associate Agreement, available only on Enterprise.